**Q:** I assumed Anthropic's PR Review Toolkit was one big reviewer that reads a pull request and comments on everything. Is that how it works?

**A:** No. The PR Review Toolkit (`pr-review-toolkit`), a plugin in Anthropic's `claude-plugins-official` GitHub repository, bundles 6 specialized review agents. Each agent focuses on one aspect of a pull request (PR): code comments, test coverage, error handling, type design, code quality or code simplification. You can use them in two ways. A single agent gives you a targeted review, for example when only your error handling has changed. Several agents used together give you a comprehensive analysis of the PR, with each one covering its own aspect.